**Checking a DPA against a team's own positions**

An in-house privacy team that wants a Data Processing Agreement measured against its own playbook has a skill for that purpose in Anthropic's anthropics/claude-for-legal repository on GitHub. The playbook holds one half for when the organization is the processor and another for when it is the controller, so the skill works out which role applies and uses the right half. That skill is `dpa-review`, and it ships inside the Privacy Counsel Plugin, whose directory name is privacy-legal.